Priya builds an internal assistant for a small game studio on Amazon Bedrock. Right now she pastes whole script files into the prompt and copies Claude's rewritten code back by hand, and she wants Claude to open and change the files in the project folder instead.

Claude's Text Editor Tool fits this job. It is a built-in tool that gives Claude file system access and text editing abilities, so Claude can work with files and directories the way a software engineer does.

"Built-in" covers only the JSON schema, the description that tells Claude which operations it can request. Claude sends requests to view, edit or create files, and Priya has to write the code that performs them. She also supplies the tool version that matches her model: `text_editor_20250728` for Claude 4 and later models, or `text_editor_20250124` for earlier Claude models.